**Free wins and tradeoffs on Claude Platform**

The cost levers on Claude Platform fall into two groups. Free wins reduce spend and leave quality untouched. Tradeoffs give up some intelligence in exchange for a lower bill.

Prompt caching is the largest of the free wins. It lowers the cost of context that repeats from one request to the next, and because quality stays the same, it is worth enabling on any workload and with any Claude model. Token hygiene, a prompt audit against the model in use, and batch processing at 50% off for work that can wait up to 24 hours belong to the same group.

Effort is a tradeoff. It exchanges intelligence for latency and cost while the model stays the same, so a team whose quality is fine but whose costs are too high can try a lower effort level before considering a migration.

Model choice is also a tradeoff, and it operates across models. Picking the right one means weighing three properties over the whole Claude model family: capability, speed, and cost. Among the newest models Anthropic measured for cost optimization, the order from lowest to highest cost and capability is Claude Haiku 5.5, Claude Sonnet 5.5, Claude Opus 5.5, and Claude Fable 5.2.

The cost side of that comparison starts from token prices. Claude models are billed per token, and the current rates for every model are on Anthropic's Pricing page at platform.claude.com/docs/en/about-claude/pricing. Those rates are an input to the comparison. The number to compare between models is cost per completed task.